**`nil?: true` on `Anthropic::BaseModel` fields**

`nil?: true` makes any field of an `Anthropic::BaseModel` (the Anthropic Ruby SDK's input schema class) accept `nil`. It combines with `required` and `optional` to give four patterns:

- `required :field, Type`: must be provided, cannot be nil.
- `required :field, Type, nil?: true`: must be provided, can be nil.
- `optional :field, Type`: may be omitted, cannot be nil if provided.
- `optional :field, Type, nil?: true`: may be omitted or be nil.

```ruby
class Passenger < Anthropic::BaseModel
  required :name, String
  required :seat, Anthropic::EnumOf[:window, :aisle], nil?: true
  optional :bags, Integer, nil?: true
end
```